**Turning off operator-only authentication: what it means for an operator change**

Operator-only authentication, when turned off for a Linked billing app, leaves customers' own OAuth access tokens as the only way to bill. That matters when the app's operator service account (the non-human account that bills linked customers) is changed. Requests made as the new operator can't bill linked customers in this configuration, and tokens held from before the change stop billing shortly after it. Every customer whose tokens the back end uses must link again. Linked billing is in beta under Claude Platform OAuth.